On a draft failure report, a process engineer has typed "material" as the cause of some mislocated holes. A colleague asks how material moved a hole, and he can't say which step he has proof for.

The root-cause-capa skill in the Claude for Manufacturing plugin tells Claude to state each candidate cause as a chain of steps, each with its own evidence, and not as a label. The skill's reference illustrates this with the candidate "material hardness above nominal":

`LOT-77219 hardness 232 HB against 187–217 HB required` → `tool wear accelerated across the run` → `true position drifted out at OP30`

A chain can be tested at each link. A link with no evidence behind it marks where the reasoning is actually weak; a one-word cause hides that gap, and a chain exposes it.